**The `$vectorSearch` stage and its values**

`$vectorSearch` is the MongoDB aggregation stage that performs the actual vector search in the March 2024 Claude Cookbook tutorial on retrieval-augmented generation (RAG) with Claude and MongoDB. As written in the tutorial's Python code, it uses the index `vector_index`, compares `query_embedding` (the vector for the user's query) against the `embedding` field, considers 150 candidate documents, and returns the top 5 matches.

```python
{
    "$vectorSearch": {
        "index": "vector_index",
        "queryVector": query_embedding,
        "path": "embedding",
        "numCandidates": 150,
        "limit": 5,
    }
}
```